Ten skills in one Claude marketplace plugin span eight areas of running a Shopify store. Those areas are email marketing, signup forms, gamified and exit-intent popups, coupon profitability, cart and checkout funnels, product pages, conversion rate optimization (abbreviated CRO) and Shopify Markets. The plugin that bundles all ten is listed under the name Shopify Sales & CRO Skills - Automations.app.